# Troubleshooting: checking retrieval apart from the Claude agent

**Situation.** You built the RAG (retrieval-augmented generation) agent from the Claude Cookbook's March 14, 2024 LangChain tutorial (Python, langchain 0.1.11, pinecone-client 3.1.0), and you want to know what paper text its search tool actually hands back.

**Step 1: run the tool by hand.** A function decorated with LangChain's `@tool` can be called without the agent, in the same way the agent executes it. The call returns the raw text of the retrieved chunks.

```python
print(arxiv_search.run(tool_input={"query": "can you tell me about llama 2?"}))
```

**Step 2: compare the tool body.** With `embed` as the Voyage AI embeddings object and `index` as the Pinecone index, the tutorial embeds the query, asks for the top five matches with metadata, and joins their text with blank lines:

```python
xq = embed.embed_query(query)
out = index.query(vector=xq, top_k=5, include_metadata=True)
results_str = "\n\n".join([x["metadata"]["text"] for x in out["matches"]])
```

**Step 3: compare what was stored.** The last line reads the `text` metadata field, so that field must have been written at indexing time. Each chunk was upserted with `{"text": x["chunk"], "source": x["source"], "title": x["title"]}` and a unique ID of the form `f"{x['doi']}-{x['chunk-id']}"`.

**Step 4: compare the registration.** If the direct run looks right, check how the function is offered to the agent. The tutorial imports `from langchain.agents import tool`, puts `@tool` above `def arxiv_search(query: str) -> str`, and lists it in `tools = [arxiv_search]`. Its docstring says when the tool applies: questions about AI, machine learning, data science, or other technical questions that arXiv papers may answer.